After his company opened the public web to Claude, Diego in HR asks it to read the staff handbook on an in-house server. The request is refused, though outside sites load.

In Claude Desktop on third-party (3P), 20.3155.0 or later, the `allowedEgressHosts` entry for public web pages, `{ "host": "*", "tools": ["WebFetch"] }`, doesn't cover such sites. If Claude Desktop finds that a site's name leads to an address on the private network, Web Fetch, the built-in tool that retrieves a URL, refuses it under that entry. The administrator can open the site by also listing its host by name, for example `"handbook.example.corp"`.

Listing doesn't help with every address. Web Fetch in the Claude tab refuses private IP addresses, one-word names such as `wiki`, and names ending in `.internal`, `.local`, `.lan`, or `.intranet`, even if they are listed.